**Q: Our repo sets `"plansDirectory": "docs\\plans"`, written by a Windows teammate. On my Mac, Claude Code's plans land in my home folder. I thought any path was accepted?**

Not every path is honored. The `plansDirectory` setting picks where Claude Code stores plan mode files, but Claude Code uses `~/.claude/plans` in cases such as these two:

* On macOS, Linux and WSL, the resolved path contains a backslash, as your Windows-style `"docs\\plans"` does.
* The path resolves outside the project root, as `"../plans"` does.

You hit the backslash case. Switch to a forward slash, which works on Windows too, so one value serves the whole team:

```json
{
  "plansDirectory": "docs/plans"
}
```